# Worked review: four findings in a Zoom Cobrowse SDK test build

Suppose a developer is testing a build of the Zoom Cobrowse SDK, which lets an agent view a customer's page after entering a session PIN. Four findings come up, and each is checked against the `zoom-cobrowse-sdk` skill in the partner-built Zoom plugin (anthropics/knowledge-work-plugins).

**Finding 1: the token server writes the API Key into `app_key`.** The skill calls this a common mistake. In the JWT, the signed token issued by your server, that claim takes the SDK Key, as in `app_key: "SDK_KEY"`, and the same key goes in the CDN URL. The API Key is meant only for optional REST API calls and is never part of the JWT.

**Finding 2: errors 1008 and 1004 appear in the logs.** Error 1008 is `SESSION_PIN_INVALID_FORMAT`, tied to the PIN length limit, so the developer's 12-character PIN must shrink to 10 characters or fewer. Error 1004 is `SESSION_COUNT_LIMIT`, which corresponds to the rule of 1 active session per browser.

**Finding 3: sessions close without anyone leaving.** Three rules can explain it. An agent left waiting for the customer for 3 minutes sees the session end automatically. After a page refresh, failing to reconnect within 2 minutes ends it. Reconnection is also limited to 2 attempts, and two failures end the session.

**Finding 4: a date picker shows the agent only the chosen date.** No fix is called for, since this is a known limitation. Date pickers, color pickers and drop-down boxes are partially synchronized, meaning that only the selected result is passed along.